A staffing agency invoices clients from a Claude usage export. After an invoice goes out, a recruiter relabels an old chat with a different client code and moves another chat into a claude.ai project. The developer of the invoicing service worries that last month's totals will now shift.

In Usage and Cost Analytics API reports with chat and session tags, which label chats and Claude Code and Cowork sessions outside projects, earlier usage keeps its tag value. That holds if someone later changes the tag, and if someone moves the chat or session into or out of a project. There is one caveat: some older usage is an exception after a move. So the relabeled chat's past usage stays with the original code, while the moved chat deserves a check if it contains older usage. These reports are in beta for eligible Claude Enterprise organizations.